# Questions from a team leaving Claude Sonnet 4 for Claude Sonnet 5.6

*These answers concern Claude Messages API code, with an example in Python.*

**Our regular expression extracts tool arguments. Is that safe?**
Replace it with a standard JSON parser. Claude Sonnet 5.6 can escape tool call arguments differently from Claude Sonnet 4, Claude Sonnet 4.5 and Claude Haiku 4.5. Relative to Claude Sonnet 4 there is one more change: trailing newlines in string values are preserved, so equality checks need review.

```python
import json

args = json.loads('{"label": "done\\n"}')
args["label"] == "done"               # False
args["label"].rstrip("\n") == "done"  # True
```

Strip the newline only where your application doesn't need it.

**When will users see a thinking summary?**
On Claude Sonnet 5.6, a summary of the model's reasoning shows up after that reasoning is finished. An app that streams summaries needs another progress indicator, or it can adopt thinking titles, a beta feature. Clients that wait for text, and setups built on LiteLLM, need protection from timeouts while Claude Sonnet 5.6 is thinking.

**Will long chats cost more?**
They can. The context window and output limit of Claude Sonnet 5.6 exceed those of Claude Sonnet 4, Claude Sonnet 4.5 and Claude Haiku 4.5. Thinking from previous turns remains in that context and is charged as input.

**Can a conversation started on an older model keep its reasoning?**
Claude Sonnet 5.6 inherits reasoning from three groups only: Sonnet models up to Claude Sonnet 5.5, Opus models up to Claude Opus 5.5, and Haiku models up to Claude Haiku 5.5. Claude Sonnet 4 falls in the first group, so send the full history when you move its conversations.